Make a list of hosts when you roll back self-hosted Claude Managed Agents with workload authorization grants (beta), the feature that gets agents OAuth access tokens. Include every authorization server's host and every `wag` credential's host, such as `mcp.example.com`. Should some other setting name them and block a server's startup, delete them there, plus whichever entries that leaves empty. In every case, none of them belongs in the old release's `mcp` lists or in `CMA_MCP__ALLOWED_HOSTNAMES`.